Ten pages per chunk is the default when Anthropic's pdf skill (REFERENCE.md in anthropics/skills) divides a large PDF to manage memory. The loop advances a start index by the chunk size, stops the final chunk at the total page count, copies that run of pages into a fresh pypdf `PdfWriter`, and names the output by dividing the start index by the chunk size, so the first file is `chunk_0.pdf`. The function that wraps this loop is `process_large_pdf(pdf_path, chunk_size=10)`, where `reader = PdfReader(pdf_path)`.

```python
total_pages = len(reader.pages)
for start_idx in range(0, total_pages, chunk_size):
    end_idx = min(start_idx + chunk_size, total_pages)
    writer = PdfWriter()
    for i in range(start_idx, end_idx):
        writer.add_page(reader.pages[i])
    with open(f"chunk_{start_idx//chunk_size}.pdf", "wb") as output:
        writer.write(output)
```